`sandbox.excludedCommands` exempts commands from the sandbox in Claude Desktop Code sessions on Claude for Government, and using it for `git commit` carries a risk. A command running inside the sandbox can modify files that git executes during a commit, such as hook scripts kept in the working tree. When the exempted `git commit` later runs, that modified code executes outside the sandbox.